**`--dangerously-load-development-channels` for a local channel**

`--dangerously-load-development-channels` is the Claude Code development flag used to test a channel you are building. A channel is an MCP server that Claude Code spawns as a subprocess and that pushes events into the session. Passing `server:webhook` after the flag starts a session that spawns the local server named `webhook`, implemented in the sample file `webhook.ts`. Channels are in research preview, and Team and Enterprise organizations must explicitly enable them.

```bash
claude --dangerously-load-development-channels server:webhook
```